**A note to a new teammate on how Claude Managed Agents sessions run tools**

You asked why our agent code looks different before and after mid-May 2026. Three Claude Managed Agents changes shipped on May 19, 2026, and each one removed a workaround.

The first concerns where tools execute. A sandbox is the environment in which an agent's tool execution takes place. On May 19, self-hosted sandboxes arrived as an alternative to running that execution in Anthropic's infrastructure. Claude Platform on AWS received them ten days afterward, on May 29, 2026, so an AWS deployment planned between those dates could not use them yet.

The second concerns big tool results. Suppose the agent runs a test suite that prints far more text than anyone expected. From May 19, an output above 100k characters, roughly 25k tokens, was automatically spilled to a file in the sandbox. The model was handed a shortened preview together with the file's path, and it could open that file to read everything. The rule covered `agent_toolset` tools and MCP (Model Context Protocol server) tools alike. When you read a transcript and a result appears cut off, look for the path before you conclude that data went missing.

The third concerns sessions that are already running. If an agent turns out to need another MCP server halfway through a job, or its tool setup has to change, the May 19 release allowed both the MCP server configuration and the tool configuration associated with an active session to be updated.

When you debug a session, ask three things in order: whose infrastructure ran the tool, whether the output crossed 100k characters, and whether the configuration changed while the session was active.